**Interview question: following a Claude batch by its ID in Java**

*Prompt given to the candidate:* "You have built a `BatchCreateParams` object named `params` for the Claude Message Batches API, which processes Messages API requests asynchronously. Using the Java SDK, explain how your program gets from submission to output."

*A strong answer* begins with the return value. `client.messages().batches().create(...)` hands back a `com.anthropic.models.messages.batches.MessageBatch`. Its `id()` identifies the batch in the later `retrieve(...)` and `resultsStreaming(...)` calls, and its `processingStatus()` reports where processing stands.

The candidate then describes polling: pause, fetch the batch again, store the fresh object in the same variable, and continue until the status is `ENDED`.

```java
MessageBatch batch = client.messages().batches().create(params);

while (!batch.processingStatus().equals(MessageBatch.ProcessingStatus.ENDED)) {
    Thread.sleep(60_000);
    batch = client.messages().batches().retrieve(batch.id());
}
System.out.println("Succeeded: " + batch.requestCounts().succeeded());

try (StreamResponse<MessageBatchIndividualResponse> results =
        client.messages().batches().resultsStreaming(batch.id())) {
    results.stream().forEach(response -> System.out.println(response.customId()));
}
```

*Follow-ups the interviewer asks:*

1. "Why `equals`?" The object returned by `processingStatus()` is an instance of a class and not a Java enum constant, so it is compared with `equals`.
2. "Why assign to `batch` inside the loop?" `retrieve` supplies the current state, and the loop condition has to test that state. The 60-second pause is one reasonable interval.
3. "How many requests worked?" Once the loop exits, `batch.requestCounts().succeeded()` gives the count.
4. "How is the output delivered?" As a stream. `resultsStreaming` returns a `com.anthropic.core.http.StreamResponse<MessageBatchIndividualResponse>`, opened in try-with-resources and consumed one response at a time with `results.stream().forEach(...)`.